Field values in Security posture activities from the Compliance API Activity Feed are not a fixed set, and detection rules need to keep working when new ones appear. Keep activities with an unfamiliar `control`, `action`, or `status`, because a risk acceptance could be recorded under an `action` your rules have never listed. To tell whether a change was automatic, avoid matching on `actor.service` values and check `actor.type`.